**Q: After I pick a new language in Claude, is there something else I must do before it takes effect? Other programs I've used need an extra step.**

A: Choosing the language is the final step. In Claude on the web and in the desktop app, the interface updates automatically after you make a selection in the "Language" section, which you open from the profile icon in the lower left corner. Pick Italian, for example, and the app's interface switches to Italian by itself. The change applies to the display language. It doesn't lock your conversations to Italian, and the language used in voice mode is controlled by its own separate setting.